**What is the "retiring" keys variable in self-hosted Claude Managed Agents, and can it stand in for the main encryption key?**

It can't. `CMA_STORE__CREDENTIALS_ENCRYPTION_KEYS_RETIRING` holds earlier encryption keys that the server can still decrypt with during a key rotation, and it needs `store.credentials_encryption_key` (`CMA_STORE__CREDENTIALS_ENCRYPTION_KEY`), the key that encrypts stored credentials in the database. It has no default and applies only with `store.backend: postgres`.

Supply it through the environment, because the server doesn't start if the setting is in its YAML file. On Docker Compose, the container receives only the variables in the `environment:` list of the `cma-server` service, so make sure the name is listed there, set the value in `.env`, and run `docker compose up -d`. A restart doesn't reread `.env`.